A landscape photographer already knows which valley he will visit next month. What he lacks is a list of specific spots: somewhere high with a wide view, some falling water, and a place to get coffee or shelter between shoots. A full trail from start to finish matters less to him than the individual stops.

The komoot connector for Claude handles this request, because it finds more than routes. It also lets Claude find highlights, which on komoot are places such as viewpoints, summits, waterfalls, cafés and mountain huts. After adding the connector from its Claude marketplace listing, the photographer can name the valley and ask Claude for viewpoints, waterfalls, cafés and mountain huts nearby. The connector's tool for highlights is `find_highlights_by_location`, which is separate from `find_routes_by_location`, its tool for routes.